**Annotated listing: two Python calls that start an engineering team on Claude Managed Agents (beta)**

The first call saves a coordinator, the agent that delegates to others. The second starts a session for it. `reviewer`, `test_writer` and `env` already exist.

```python
lead = client.beta.agents.create(
    name="Engineering lead",
    model="claude-opus-5-6",
    system="You coordinate engineering work. Delegate code review to the reviewer and test writing to the test agent. For a change across many files, start a workflow run that reviews them in parallel.",  # (1)
    tools=[{"type": "agent_toolset_20260401",  # (2)
            "default_config": {"permission_policy": {"type": "auto"}},
            "configs": [{"name": n, "enabled": False} for n in ("web_fetch", "web_search")]}],
    multiagent={  # (3)
        "type": "multiagent_20261001",
        "subagents": {"type": "enabled",
                      "predefined_agents": [reviewer.id, test_writer.id]},
        "workflows": {"type": "enabled"},  # (4)
    },
)

session = client.beta.sessions.create(  # (5)
    agent=lead.id, environment_id=env.id, async_tools={"type": "enabled"},
    budget={"type": "limit", "max_list_cost": {"amount": "2500", "currency": "USD"}},
)
```

1. The prompt does two jobs. Its second sentence says which member gets which work, and its third says when a workflow run should begin.
2. `tools` describes what the coordinator itself can use: the agent toolset under an `auto` permission policy, with `web_fetch` and `web_search` both switched off.
3. Delegation is switched on by this top-level argument, a sibling of `tools`. No entry in `tools[]` configures it. `agents.update()` takes the same field.
4. Dynamic workflows, runs meant for work with many pieces, are already on by default for this type. Writing `{"type": "enabled"}` goes together with the prompt line in (1) and the budget in (5). If workflows are unwanted or cost must stay low, write `{"type": "disabled"}`, the only way to turn them off.
5. The session call mentions no roster, since the roster is resolved from the coordinator's config. The budget amount is in cents, so `"2500"` is $25.

On Amazon Bedrock, `multiagent` accepts only the `coordinator` type, so this listing does not apply there.